The `/` autocomplete in Claude Code can list a user's own multi-agent commands next to the bundled `/deep-research`. To get one there, the user asks Claude to write an orchestration script for the task, runs it, and saves it after a run gives the desired outcome. A command made this way is a saved workflow. Dynamic workflows require a paid plan, Anthropic API access, Amazon Bedrock, Google Cloud's Agent Platform or Microsoft Foundry, and Pro users enable them from the Dynamic workflows row in `/config`.